Viewing usage reports and analytics through the Zoom REST API requires a scope. The Zoom plugin for Claude, a partner-built plugin in the anthropics/knowledge-work-plugins repository, states which one in its Reports reference, the file that documents the daily usage, meeting details, meeting participants, webinar participants and active/inactive host reports. According to that file, the scope needed to view reports is `report:read`.